Publishing a new version of the claude-quickstarts webhook-demo agent takes two steps: an edit and a re-run. Suppose a reader wants different wording in the system prompt, or a different setting in the frontmatter configuration. Either change is made in `agents/webhook-demo.md`. The agent's ID and version were recorded in `claude-lock.json` when it was first created, so the next run updates that same agent with a new version. The command to repeat is `ant apply`:

```sh
ant apply .
```